AI Fluency for Scientists (beta) on Claude Academy is divided into short lessons, each taking 2 to 7 minutes. Most of them are hands-on exercises carried out in Claude, so the learner spends the larger share of the lessons working with Claude directly. The course has 40 such lessons in all.